`spiffe://prod.example.com/ns/inference/*` is a wildcard value for `subject_prefix`, the Anthropic federation rule field that matches a SPIFFE workload's ID for Claude API access. It covers the workloads registered under that path and maps them to the rule's Anthropic service account. Use it only when every one of those workloads should share that account. Otherwise keep `subject_prefix` as specific as the workload allows, for example the exact ID `spiffe://prod.example.com/ns/inference/sa/worker`.